**A security setting seems to be missing on Bedrock**

If a recommended security setting can't be found on Amazon Bedrock, or starts from an unexpected default, the platform may be the cause, as some settings are unavailable or default differently there. For your responsibilities on Bedrock, read AWS's "Security and IAM roles for Claude Managed Agents". Bedrock is one of four platforms, alongside the Claude API, Claude Platform on AWS, and Claude Models on Google Cloud (Anthropic managed), that offer Claude Managed Agents in beta. The feature's beta header is `managed-agents-2026-04-01`.